**Production traffic as an eval input source**

Production traffic means the real requests that a deployed Claude application receives, and it can supply the input examples for an eval. Using it comes with a mandatory step: the builder asks the eval's user about data retention and about PII (personally identifiable information). Timing is part of the requirement. Both topics are raised before any data is pulled, and raising them only after the input file has been committed to the repository is too late.